**No spans after installing only `anthropic`**

Installing the Anthropic Python SDK alone does not record any OpenTelemetry spans for Claude requests. Recording needs two additions, `opentelemetry-sdk` and an exporter. The October 13, 2026 Claude Cookbook tracing notebook (Python 3.11+, with tracing in beta) picks `opentelemetry-exporter-otlp-proto-http` as its exporter package:

```bash
pip install -qU "anthropic>=1.14.0" opentelemetry-sdk opentelemetry-exporter-otlp-proto-http python-dotenv
```

The extra installs are needed because the `anthropic` package's sole OpenTelemetry dependency is an interface package with no recording of its own, `opentelemetry-api`.